`messages.create` with `stream=True` and `messages.stream` both stream from the Claude API in the Anthropic Python SDK, but they hand back different things. The first gives only an iterable of events. It builds no final message object, so it consumes less memory. The second, `client.messages.stream(...)`, is the choice for accumulated text and a final message.

```python
from anthropic import Anthropic

client = Anthropic()

stream = client.messages.create(
    model="claude-opus-5-6",
    max_tokens=1024,
    messages=[{"role": "user", "content": "List the planets."}],
    stream=True,
)
for event in stream:
    print(event.type)
```